Don't give up the setup token as soon as setup finishes. In a Claude Enterprise MCP tunnel's replacement of a setup-created certificate authority (CA), the token is retained until a tool call through the tunnel succeeds. If you obtained more than one token during the work, all of them are covered by the cleanup: an Owner revokes each that's still unrevoked under **Setup tokens**. Helm installs have one further item to remove, any Secret named `tunnel-setup`.